**Should I add protections to every Claude prompt so it can't reveal its instructions? It seems like there's no downside.**

There is a downside. A prompt leak is the exposure of information contained in your prompt, and guarding against it is a trade-off. The evaluation set in the Claude Cookbook's Retrieval Augmented Generation guide (July 2, 2024) names two factors to weigh. The first is the risk of leaking sensitive information. The second is the impact on model performance, because leak protections add complexity.

Decide case by case: consider how sensitive the prompt's contents are, then balance that risk against the performance you might lose from the added complexity.